"Cell B: 31.4 h, rung 2, closed-job actuals" shows how the hours a job adds should be reported: a work centre, a figure, and the basis for that figure. The figure is setup plus run hours, taken from the winning rung for each operation on the ladder in `hours-ladder.md`. When the load check rests on first-principles hours, that has to be stated. The rule is the first step of the delivery-date check in the `quote-build` skill of Anthropic's Claude for Manufacturing plugin.